A developer at a ride-sharing startup is connecting Claude to private fleet-management tools. His draft runbook has him pasting a token into a secret store and generating certificates by hand for every deployment, and he would like the software to handle those steps.

For MCP tunnels on Claude Platform, a research preview on the Claude API for reaching private Model Context Protocol (MCP) servers, the recommended answer is programmatic access. It is one of two ways for the tunnel stack, the components running in his network, to authenticate to the Tunnels API. He sets up Workload Identity Federation at the time he creates the tunnel. From then on the stack mints short-lived API tokens from his identity provider, fetches the tunnel token, and both generates and registers a certificate authority (CA) certificate automatically. The alternative, manual authentication, has him supply static credentials himself.